# Worked example: trying a new system prompt with Claude Managed Agents versions

A team runs a coding agent on Claude Managed Agents (beta) and wants to test a shorter system prompt while several sessions are in progress. An agent here is a persisted configuration, and a session is a run that references it.

**Starting point.** The team created the agent once with `POST /v1/agents`, the call that sets `model`, `system`, `tools`, `mcp_servers` and `skills`. It saved both `agent.id` and `agent.version`. Call that saved version A. This agent is managed through the API, not with the `ant apply` CLI command.

**The edit.** The team sends the new prompt with `POST /v1/agents/{id}` on the existing agent. Because the update changes the agent, it yields a new immutable version, B. Version A is unchanged.

**Sessions in progress.** Each was pinned to A when it was created and remains on A, so the edit doesn't break them.

**The comparison.** New sessions get the latest version, B, unless they pin another. For an A/B test, the team pins each group in the Python SDK (other arguments omitted):

```python
control = client.beta.sessions.create(
    agent={"type": "agent", "id": agent_id, "version": version_a},
)
candidate = client.beta.sessions.create(
    agent={"type": "agent", "id": agent_id, "version": version_b},
)
```

**The rollback.** Suppose B regresses. The team pins new sessions to `version_a`, and they run with the earlier prompt.

Safe iteration, side-by-side testing and rollback are what versioning provides, and versioning is why Managed Agents keeps agents separate from sessions. Had the team called `agents.create()` on every run, none of these three would work.